A ski resort's snow-report writer stores the measured size of each of its prompt templates, all taken on Claude Mythos 5. The team is upgrading to Claude Fable 5.2 and has opened a ticket to remeasure everything.

That ticket can be closed. Six models share one tokenizer, the scheme that splits text into tokens: Claude Fable 5.2, Claude Mythos 5.2, Claude Fable 5.1, Claude Mythos 5.1, Claude Fable 5 and Claude Mythos 5. It first arrived with Claude Opus 4.7. A prompt counts the same on all six, so an `input_tokens` value that the token counting endpoint (`/v1/messages/count_tokens`) returned for `claude-mythos-5` also holds for `claude-fable-5-2`.

Numbers from models before Claude Opus 4.7 are a different case. The six models count roughly 30 percent higher than those, with the exact increase depending on content, so any template measured on such an older model needs a fresh count.